Prompt caching reads on Claude are billed as a share of the model's base input price, and the share varies by model. Claude Fable 5.2, Claude Mythos 5.2, Claude Fable 5.1 and Claude Mythos 5.1 charge 2.5%. Claude Opus 5.6, Claude Opus 5.5, Claude Sonnet 5.6 and Claude Sonnet 5.5 charge 5%. Other models, Claude Haiku 4.5 among them, charge 10%.